Amara keeps an internal wiki for a small architecture firm, with one entry for each piece of software the staff use. A project lead has asked to link the firm's Airtable data to Claude, and Amara wants the entry to record exactly which operations that link offers.

The Airtable connector for Claude provides 12 tools, which are the named operations it makes available in a conversation. Its listing in the Claude marketplace gives them in alphabetical order:

- `create_field`
- `create_records_for_table`
- `create_table`
- `get_table_schema`
- `list_bases`
- `list_records_for_table`
- `list_tables_for_base`
- `ping`
- `search_bases`
- `update_field`
- `update_records_for_table`
- `update_table`

Amara can copy these names into her entry as written. Three of the 12 begin with `create_`, three with `update_` and three with `list_`, and the remaining three are `get_table_schema`, `ping` and `search_bases`.